Protecting fixed reference material from prompt-injection poisoning is the reason for giving a Claude Managed Agent a second, `read_only` memory store that it consults but cannot alter. For a product where each customer needs separate memory, every end user or customer gets a dedicated store, attached per session alongside that user's own credential vault. Memory that grows messy is left to the roadmap, under Dreams consolidation, a research preview. These mappings belong to the learning question in Anthropic's launch-your-agent skill.